**When real traffic can start after an EFS attach**

Real traffic waits on evidence in the bucket itself. After attaching customer-owned storage for Enterprise Frontier Safeguards (EFS, in beta), keep to non-sensitive test requests, note when the first new object appears, and continue that way for 10 more minutes, since the change reaches Anthropic's servers at different times. This method fails for a bucket that another workspace already writes to, so check with your Anthropic account team before real traffic in that case. The objects that count are the ones arriving under `slab/` or `safeguards-data/slab/`.